**From a local MCP server to a UI rendered in Claude**

Watching your own MCP App draw inside a Claude conversation starts with making the MCP server reachable from the internet, either at a public HTTPS URL or, during development, through a tunnel. The quickstart dice server has no access control as written, so its tools are open to whoever can reach the address; put authentication in place before offering it to others. Once it is reachable, register it in Claude by URL, switch it on in a chat and request a dice roll. A server registered this way is called a custom connector.